**Before I remove a target from a Claude Tag bundle I want to fetch it and check it's the right one. How would I do both steps in Python?**

Use `retrieve` and then `delete` on `client.beta.organization.claude_tag.bundles.targets`, a beta resource in the Anthropic Python SDK. Each call needs the target's ID and the ID of the bundle that holds it.

```python
targets = client.beta.organization.claude_tag.bundles.targets

target = targets.retrieve(target_id, bundle_id=bundle_id)
deleted = targets.delete(target_id, bundle_id=bundle_id)
```

Both requests go to /v1/organizations/claude_tag/bundles/{bundle_id}/targets/{target_id}. The fetch is a GET that returns `BetaClaudeTagBundleTarget`, and the removal is a DELETE that returns `BetaClaudeTagDeletedBundleTarget`.